**Q: I found `policy_advisor.md` in the claude-quickstarts repo, under the self-hosted sandboxes example. I assume Anthropic wrote it for that quickstart?**

No. The file is NVIDIA OpenShell's policy advisor guide, copied unmodified from OpenShell v0.1.2 and licensed under the Apache License 2.0. In anthropics/claude-quickstarts it lives at `managed-agents/self-hosted-sandboxes/openshell-policy/sandbox/openshell-skills/policy_advisor.md`.

The guide, titled "OpenShell Policy Advisor", applies to one situation: OpenShell has blocked a network request, and the response or the logs say `policy_denied`. It tells the agent in the sandbox how to draft and submit a policy proposal in that case. The README beside the file says to replace it with the same file from the OpenShell release you run.